**Q: I've never used a legal service before, and I'm honestly not sure how I'd find the right lawyer for where I live. If I use Rocket Lawyer through Claude, how do I get paired with someone?**

You start by describing your matter to Claude. According to Rocket Lawyer's listing in the Claude marketplace, a user who has a legal question, or a situation that calls for an attorney's judgment, can explain it to Claude and be matched with a Rocket Lawyer attorney in the user's jurisdiction. The match is therefore tied to your jurisdiction, and the attorney comes from Rocket Lawyer's network. Using the plugin requires a Rocket Lawyer account, which is free to start.